While reading a valuation draft, an equity research editor wonders how the blended discount rate weighted shareholders against lenders, and whether total debt or debt after cash was used. In the dcf-model skill, part of the model-builder agent plugin in Anthropic's financial-services GitHub repository, both weights are shares of enterprise value (EV), and the debt weight uses net debt:

```
Equity Weight = Market Cap / EV
Debt Weight = Net Debt / EV
WACC = (Cost of Equity × Equity Weight) + (After-tax Cost of Debt × Debt Weight)
```

WACC stands for weighted average cost of capital. Net debt is total debt minus cash, and EV is market cap plus net debt, so the two weights add up to the whole. Debt enters at its after-tax cost. On the sheet, each product appears in the Contribution column, beside the Weight and Cost columns.